# Design note: how a Claude plugin identifies and describes itself

A Claude plugin presents itself in two places: the manifest at `.claude-plugin/plugin.json` and, once published in Anthropic's directory, the README. This note records the decisions to make for each before a first release.

**Identity versus label.** The manifest separates the two. `name` is the value by which people install the plugin and refer to it, which makes it permanent: choose something specific to your product and never change it once the plugin is released. `displayName` is the label, and it is the field to edit when the wording should change. In the manifest below, `expense-reports` stays fixed while "Expense Reports" can be revised.

```json
{
  "name": "expense-reports",
  "displayName": "Expense Reports",
  "version": "1.0.0",
  "description": "File, track, and approve expense reports from a conversation, using your finance system's connector and your company's approval rules.",
  "author": { "name": "Example Corp", "url": "https://example.com" },
  "license": "MIT"
}
```

**Common fields.** Every Claude app and the directory read all six fields shown: `name`, `displayName`, `version`, `description`, `author`, and `license`. Write `author` as an object holding `name` and `url`.

**Listing text.** The description on a directory listing is the plugin's README. A plugin loads without a README, but validation blocks a directory submission that has none. Plan for at least 40 words outside code blocks, explaining what the plugin does, how someone uses it, and what data it sends.

**License.** Setting `license` in the manifest meets the directory's license requirement; a `LICENSE` file in the plugin folder is the alternative.